**Claude Fable 5.2 gives me a 400 when I name a tool in `tool_choice`. I figure letting it pick with `any` is the looser option that will pass?**

It will fail the same way. Claude Fable 5.2 is one of eight models on the Claude API that reject forced tool use, and the 400 error applies to both forcing types, `tool` and `any`, regardless of thinking settings. The eight are:

- Claude Fable 5.2 and 5.1
- Claude Mythos 5.2 and 5.1
- Claude Opus 5.6 and 5.5
- Claude Sonnet 5.6 and 5.5

On these you need an alternative. Leave `tool_choice` at `auto`, which works on every model, and ask for the tool in a `user` message, such as `Use the get_weather tool in your response.` Claude might still answer without calling it, so check the response for a `tool_use` block.